**My Claude Managed Agents session stalled on a tool call during a weekend batch run. Nobody's at a keyboard. What should my code reply?**

Reply `deny`. The pause comes from the `auto` permission policy, which is set on the agent's toolset like this:

```typescript
default_config: { enabled: true, permission_policy: { type: "auto" } }
```

Under that policy a tool call can stop and wait for approval. Your TypeScript application gives the answer from the same loop that streams the session's events, so that loop is where the handling belongs. For a run that no person is watching, such as your weekend batch, the answer to a paused call is `deny`. A handler that answers `allow` to every paused call is never acceptable, whether the run is attended or not.